**Briefing: the Versori Skills plugin**

Versori Skills is a plugin listed in the Claude marketplace on claude.com, and its maker is Versori. The plugin is a package of skills with one purpose: building data integrations. Two named technologies define its scope. One is the Versori platform, and the other is versori-run, an SDK (software development kit).

*Capabilities.* Versori's marketplace listing names five things that Claude can do with the plugin:

| Stage | What the listing says Claude can do |
|---|---|
| Setup | Bootstrap projects |
| Configuration | Configure systems and connections |
| Code | Generate type-safe TypeScript workflows |
| Checking | Run local validation via Deno |
| Release | Deploy to production |

The stage labels in the left column are only a reading aid, while the actions on the right are Versori's own claims. Taken together, the five actions cover a span that begins with starting a project and ends with a production deployment. TypeScript is the language of the generated workflows, and Deno is the tool through which they are validated locally.

*Method.* The listing also states how the code is meant to be produced. In Versori's words, the plugin works "with a research-first approach that grounds code generation in gathered API documentation." An API (application programming interface) is the interface through which one program communicates with another. Under this approach, research comes before code: documentation for the APIs is collected, and the generated code is based on it.